Priya knows her new Claude Code plugin will contain a skill and some hooks, and she would rather edit example files than begin from an empty folder.

The `--with <components...>` flag of `claude plugin init` scaffolds starter files along with the plugin. It accepts `skills`, `agents`, `hooks`, `mcp`, `lsp`, `output-style`, or `channel`, and she can list several:

```bash
claude plugin init my-helper --with skills hooks
```

Claude Code validates what it wrote and then prints `Created plugin "my-helper" at ~/.claude/skills/my-helper`. After that line come two useful details: the id the plugin loads as, and the `claude plugin disable` command that turns it off. A value outside the accepted list makes the command exit `1` without writing anything.